Consider Claude Sonnet 5.5 as an executor with a Claude Opus 5.5 advisor through the Claude API's beta advisor tool. Any `advisor_message` entries must be priced at Opus 5.5's rates, because advisor tokens take the advisor model's prices. The top-level `usage` totals also leave out some tokens in this setup, as they do when compaction is enabled. In both cases the correct place to sum token counts is `usage.iterations`.